A specialty tea importer has analytics, catalog, inventory and pricing systems but nothing for marketing campaigns. Its developer, adapting the merchant agent from the open-source Claude for commerce blueprint, is about to hunt through the tool definitions and the prompt, deleting every reference to campaigns by hand.

The blueprint's configuration flags make that editing unnecessary. When a flag switches off a system the business doesn't have, two things drop out of the agent: the tools for that system and the prompt lines about it.

Switching off missing systems is one step in adapting the reference by hand, and the step applies whether the project is the shopping agent or the merchant agent. The other steps are implementing that agent's backend interface over the company's services and setting the brand name, assistant name and voice.